Zero rows come back when the developer of a stargazing Q&A app on the Claude API runs this query, and she takes it to mean that nothing at Anthropic has examined the traffic:

```bash
curl --fail-with-body -sS -G \
  "https://api.anthropic.com/v1/compliance/activities" \
  --data-urlencode "activity_types[]=anthropic_access" \
  --data-urlencode "limit=50" \
  -H "x-api-key: $ANTHROPIC_COMPLIANCE_ACCESS_KEY" \
  -H "anthropic-version: 2026-10-21"
```

The request reads Access Transparency events from the Compliance API Activity Feed, and `anthropic_access` events record human views only. Anthropic's automated safety systems and classifiers process content during normal operation without writing them. An event appears only if a human reviewer later views the content.

The accurate reading of an empty feed is that no human at Anthropic has viewed her covered content, bearing in mind that events can take up to 2 business days to arrive. It does not mean automated systems left the content unprocessed.